**I have the ID of a ClaudeTag Slack channel. What are the Go calls to fetch it and to modify it? I expect the modify call is a PATCH.**

The modify call is a POST. In the Anthropic Go SDK, the beta service `client.Beta.Organization.ClaudeTag.SlackChannels` has `Get` and `Update`, and both target /v1/organizations/claude_tag/slack_channels/{id}. `Get` uses GET on that path and `Update` uses POST.

```go
var getParams anthropic.BetaOrganizationClaudeTagSlackChannelGetParams
channel, err := client.Beta.Organization.ClaudeTag.SlackChannels.Get(ctx, id, getParams)

var updateParams anthropic.BetaOrganizationClaudeTagSlackChannelUpdateParams
// fill in updateParams here
updated, err := client.Beta.Organization.ClaudeTag.SlackChannels.Update(ctx, id, updateParams)
```

The `id` argument is a string that follows the context. Both methods return `*anthropic.BetaClaudeTagSlackChannel` and an `error`, so `channel` and `updated` have the same type.